To match search results to the query that produced them in a Claude Messages API response, compare identifiers. When Claude calls the web search tool directly, the content typically runs in four steps: text announcing the search, the query, the results, and answer text with `citations`. The query sits in `input.query` of a `server_tool_use` block (`name: "web_search"`, with an `id` beginning `srvtoolu_`). The results arrive in a `web_search_tool_result` block that points back through `tool_use_id`. To learn how many searches ran, read `web_search_requests`:

```json
"usage": {
  "input_tokens": 6039,
  "output_tokens": 931,
  "server_tool_use": {"web_search_requests": 1}
}
```